A text-to-SQL tool for a warehouse dashboard reports a 95 percent pass rate in testing, yet users see wrong queries more often than that suggests. Reading the test harness, an engineer finds that it quietly gives each failed question a second try and records whichever attempt passed.

When an eval feeds `/claude-api hillclimb`, the loop of running a fixed eval and revising a Claude-powered app, scoring should be strict per attempt. A case that passed only on retry counts as a fail. For example, if Claude writes a broken query for "pallets shipped last week" and then gets it right on the runner's second try, that case is scored as failed.

The app's owner can decide otherwise and count retried passes, but that is a decision the owner makes explicitly. Without it, the strict rule applies, and the engineer should change the runner's scoring to match.